**Q: We're considering having customers type their server URL in Claude while adding our connector. Any downside for Claude sign-up?**

Yes, a significant one. Any form that a connector displays in Claude before it connects, whether a server URL field, a region picker, or another required field, means Claude shows no **Continue with Claude** dialog box. That dialog box is how the beta sign-up feature lets people who add your connector create an account in your product.

The form affects your own tooling too. A connector with such a form can be missing from **Connectors** on the OAuth app's **Settings** tab in the Claude Console, or it can appear without a test button.